Adaptive-thinking traffic is compatible with Claude API cache pre-warming, in which a `max_tokens: 0` request writes the prompt cache ahead of the first real call. Matching it means sending the same `thinking` value and the same `effort` value that real requests use. The values in this Python call are examples, to be replaced by the application's own:

```python
client.messages.create(
    model="claude-opus-5-6",
    max_tokens=0,
    thinking={"type": "adaptive"},
    output_config={"effort": "high"},
    system=[{
        "type": "text",
        "text": SYSTEM_PROMPT,
        "cache_control": {"type": "ephemeral"},
    }],
    messages=[{"role": "user", "content": "warmup"}],
)
```